"Connection refused" greets the agent each time it runs the migrations for a climbing gym's membership app, even though `psql` is clearly present. The developer suspects that only the client was installed and starts pricing a hosted test database.

No outside database is needed. A Claude Managed Agents (beta) cloud sandbox includes the PostgreSQL 16 server along with `psql`, but the server is not running by default. Redis 7 is in the same state: the server and `redis-cli` are installed, and the server is stopped. The agent's instructions should tell it to start whichever server the tests need before connecting.

For lighter checks, SQLite is available through language bindings, such as Python's `sqlite3` module. These databases come with `cloud` environments; self-hosted sandboxes contain whatever your worker provides.